A 400 error on opening a Claude Managed Agents (beta) event stream with previews has two possible causes in the preview opt-in. Either the request listed an event type other than `agent.message` or `agent.thinking`, or it included more than 100 values. Both limits belong to `event_deltas[]`, the query parameter that every connection wanting live previews must add for itself, repeated for each event type. The Python SDK takes it as a list:

```python
with client.beta.sessions.events.stream(
    session.id, event_deltas=["agent.message"]
) as stream:
    for event in stream:
        print(event.type)
```